Manoj Patel installed a deployment plugin from his shell, and the output ended with a block headed `Review what <plugin> can do`, with the plugin's name filled in. He almost scrolled past it.

Claude Code prints that warning from `claude plugin install` or `claude plugin enable`. The lines beneath it list broad permissions the plugin gives itself, such as running any shell command without asking. Manoj should read them, and if he doesn't accept them, remove the plugin with `claude plugin uninstall <plugin>` using the `--scope` he installed it at, then restart open sessions.

Two limits apply. The warning needs feature-flag fetching, and it doesn't list everything a plugin can run; MCP servers, for example, are left out. It therefore doesn't replace reviewing each plugin before installing it.